**Moving on to the next user message after a long turn**

Suppose Claude wrote a long guide over three requests and the user now has a follow-up question. The conversation history should contain one `assistant` message for that guide, with the blocks of the third response added after those of the first two. The follow-up is sent without the resumption token, since the token served only to continue the paused turn. This is the handling that Resumable Messages, a beta feature of the Claude API, call for when the last response's `stop_reason` is a value such as `end_turn`.